While testing an agent for a recipe site on Amazon Bedrock, Deshawn notices something odd. When he creates or updates one of the agent's saved notes, the reply shows `null` where the text should be. When he fetches the same note by its ID, the text is there. He suspects his writes are failing.

The difference comes from the `view` query parameter on the Claude API's memory operations, which controls whether a memory (a text document in a memory store) is returned with its `content`. Its default depends on the operation. List, create, and update operations default to `basic`, which returns `content` as `null`. Retrieve operations default to `full`.

So Deshawn can check a write by calling Retrieve a Memory, `GET /anthropic/v1/memory_stores/{memory_store_id}/memories/{memory_id}`, with no `view` parameter, and the text is included. The documented example sends `anthropic-beta: managed-agents-2026-04-01`.